`user.message` events remain available after an outcome has been defined on a session in Claude Managed Agents (beta). An outcome states what the finished result should look like and supplies a rubric for grading it. While the agent works toward it, a `user.message` directs that work as it progresses. Sending one is optional. Left alone, the agent keeps working and iterating by itself, and it stops when it succeeds or when its iterations run out.